An observatory's developer wrote a short script that moves each URL in the identity provider's metadata onto the tunnel hostname, so that astronomers can sign in to a telescope-booking MCP server from Claude Enterprise. The script also rewrote the key-set address and trimmed fields that it didn't recognize.

Split metadata, the MCP tunnel method that edits the OAuth documents, leaves some values where they were. `jwks_uri` and any introspection endpoint stay on a hostname that the MCP server can reach, because the MCP server calls them and a tunnel hostname accepts connections only from Claude. The `S256` entry also stays:

```json
{
  "code_challenge_methods_supported": ["S256"]
}
```

The script should touch only what Claude needs on the route's tunnel hostname: `issuer`, the token and registration endpoints, and any revocation or userinfo endpoint. It should leave `authorization_endpoint` on a host that browsers can reach.